**Plist on macOS, registry value on Windows: Claude Code policy formats**

An administrator pushing Claude Code settings to managed Macs delivers a plist whose top-level keys match the settings keys, for instance `extraKnownMarketplaces`. For Windows devices the shape differs: the whole settings JSON goes into one registry value as a string. Both formats belong to the same delivery mechanism for Claude Code managed settings, which is MDM policies.